**Q: How should I tune effort on Claude Sonnet 5.6? If the results aren't good enough, do I jump straight to the top setting?**

Climb gradually instead. Claude Sonnet 5.6 supports all five levels of the effort parameter, which sets how many tokens it spends. Start by explicitly setting `medium`, its default, through `output_config.effort` in the Messages API, then test the other levels on tasks of your own. When `medium` falls short, try `high` and `xhigh` first; `max` can consume many more tokens without improving anything. In the other direction, `low` saves tokens, but Claude Sonnet 5.6 checks its work less at that level.